Which scope a Compliance Access Key needs for claude.ai Security posture data depends on the job. Collecting attestation events from the Compliance API Activity Feed, for instance to send them to a security information and event management (SIEM) system, calls for `read:compliance_activities`. Fetching current control results from the Security posture endpoint, for instance for a dashboard, calls for `read:compliance_org_data`. A tool doing both jobs can hold those two scopes, or it can rely on the one scope accepted for either task, `read:org_audit`.